**Before production traffic reaches Claude Sonnet 5.6**

Production traffic should move to a new model only after the migrated code has been tested in a development environment. That test is the final step of every Messages API migration to Claude Sonnet 5.6. At the other end, the first job is to change the model ID and verify support in five places: the platform, the deployment, the region, the SDK, and a gateway if you have one. The ID to set is `claude-sonnet-5-6`, whichever model you start from.